**New quality manager here. I can't find our customer's 8D format today, and we've never done a trade study. Will Claude for Manufacturing just drop in a generic template so we can move on?**

It is told not to. The plugin's `onboarding` skill instructs Claude to derive each template's structure from one real example and never from a generic version. Its reasoning is that a customer-required 8D has a contractual shape, and "a plausible-looking substitute is worse than an admitted gap." You can still move on, because the skill lets users defer templates freely and tells Claude not to imply urgency. Your second case is the skill's own example: a plant that hasn't run a trade study yet has no reason to produce a trade study memo template on day one.